**Changing `outputStyle` mid-session**

`outputStyle` is the Claude Code setting that names the active output style, a saved set of instructions for Claude's role, tone, and output format. If you change the key while a session is running, Claude uses the new style starting with your next message. Switching the value from `"Explanatory"` to `"Learning"`, for example, takes effect on the message you send after the edit.